**Q: My call that continues a Claude API message thread failed. How do I tell a dead thread from some other bad request?**

Read the error code in the error body, at `error.details.error_code`. With message threads (beta, flag `message-threads-2026-08-12`), a request that sends `"thread": {"type": "continue", ...}` can fail with one of three codes meaning the thread can't be continued: `thread_not_found`, `thread_already_continued`, or `thread_continue_in_flight`. In the Python SDK you can pull the code from a caught exception `e` like this:

```python
LOST = ("thread_not_found", "thread_already_continued", "thread_continue_in_flight")
details = e.body.get("error", {}).get("details") if isinstance(e.body, dict) else None
lost = (details or {}).get("error_code") in LOST
```

When `lost` is true, resend the whole conversation on a new thread. Otherwise, re-raise the exception.